**`"resultType": "input_required"` after an incomplete retry (MCP SEP-2322, ephemeral workflow)**

`"resultType": "input_required"` is the server's answer when a retried `tools/call` lacks required information in `inputResponses`. This applies to the ephemeral workflow, where the server keeps no state, in Model Context Protocol SEP-2322 (Multi Round-Trip Requests, Final, created 2026-02-03). The result's `inputRequests` field asks for the needed data. In the `result` below, a `github_login` entry uses `elicitation/create` in form mode. The current specification governs later changes.

```json
{
  "resultType": "input_required",
  "inputRequests": {
    "github_login": {
      "method": "elicitation/create",
      "params": {
        "mode": "form",
        "message": "Please provide your GitHub username",
        "requestedSchema": {
          "type": "object",
          "properties": {
            "name": {
              "type": "string"
            }
          },
          "required": ["name"]
        }
      }
    }
  }
}
```